A backend developer launches a service on Friday and has no traffic history to tell him where the alarms should trip. Sachin Malhotra, an engineer on Anthropic's Continuous Integration team, named this as one of two major failure modes his team previously had in detecting incidents. It is hard for humans to set perfect rules with perfect thresholds, especially without enough data to analyze traffic patterns. The second failure mode was alert fatigue, since checking and vetting every alert that fires is tedious. For the first, his August 18, 2026 article on Claude Tag explains that the team has Claude analyze the data and incoming alerts for the first few days of a new service. Claude suggests additional rules and fine-tunes any that are overly broad or narrow.